**Q: Can our IT admin self-serve MCP tunnels for claude.ai, or is there some approval step?**

Self-service isn't possible. MCP tunnels, which connect private Model Context Protocol (MCP) servers to claude.ai, are switched on by Anthropic for each organization individually, and no member of your organization has a setting for it. A request to your Anthropic account team is the sole route. Put your organization ID in the request; it appears under **Organization settings > Organization and access** at `https://claude.ai/admin-settings/organization`.

Check eligibility before asking. The feature requires the Claude Enterprise plan, and some compliance configurations, the HIPAA configuration among them, exclude it. Once access is granted, members with the Owner or Primary Owner role see **Tunnels** in **Organization settings**.